On a busy release day, a repository for video game mods receives a flood of angry comments. The evening Python job puts them all in one Claude API prompt for `claude-haiku-4-5-20251001`, and the reply breaks off before the JSON is complete. The request still has the small output limit copied from a one-comment checker.

Batched content moderation, where several messages are assessed in a single call, can produce longer responses, since each violating message gets an entry with its `id`, categories and explanation. The `max_tokens` parameter might need to be increased so those responses fit. Anthropic's batch example sets `max_tokens=2048`, while its single-message `moderate_message_with_definitions` function uses `max_tokens=200`.

Before raising the value further, the developer should check how many tokens the chosen model can output at most. That maximum appears in the "All models" table of Anthropic's documentation.